**My handler appends `message_delta` payloads to the chat bubble, because that's the change to the message, right? The bubble stays empty.**

The name misleads here: Claude's words travel in `content_block_delta`. That event is the incremental content update of a Claude stream, sent per token or chunk. `message_delta` reports updates about the message as a whole, namely `stop_reason` and usage. The raw Server-Sent Events make the difference visible:

```
event: content_block_delta
data: {"type":"content_block_delta","index":0,"delta":{"type":"text_delta","text":"Hello"}}

event: message_delta
data: {"type":"message_delta","delta":{"stop_reason":"end_turn"},"usage":{"output_tokens":12}}
```

Fill the bubble from `content_block_delta` events whose `delta.type` is `text_delta`, reading `event.delta.text` in the TypeScript SDK. Keep the `message_delta` handler for learning why generation ended and for tracking tokens.